Benchmarking workforce metrics across industries, tracking how fast companies hire and lose employees, and analyzing trends in headcount are tasks that a Claude user may want a plugin for. Searching company databases and exploring corporate structures are two related tasks. All five appear in the Claude marketplace description of a single plugin, Aura, whose listing says it enables users to do each of them.